The automated safety checks for Claude's built-in browser and Claude in Chrome run before most actions in Auto, the mode with automatic approval. These checks can see the latest screenshot, and Anthropic can keep a copy of that screenshot in its record of the check. Both browsers are designed to hide some sensitive information that users enter, such as passwords and credit card information, but detection won't catch everything.